**Back from lunch, and my remote task in Claude Desktop stopped while I was disconnected. How do I restart it?**

Open the task's SSH session in Claude Desktop. From there, either select **Try again** or send a message in the task's conversation.

Tasks can stop or wait while Desktop is disconnected, for example when Claude Code's sign-in on the remote machine expires or when Claude needs your approval or an answer. If you'd rather continue from a terminal on the remote machine, don't run `claude --resume` for the conversation while its Claude Code process is still running, because both processes then write to the same conversation.